A plain prompt, with no skill behind it, was sufficient for one event outreach task described by Anthropic's John Albert on August 7, 2026. Working across an account executive's book, Claude reviewed usage data and CRM history, rated every account against the business development team's ideal customer profile (ICP), and surfaced the best-fitting accounts along with contacts to invite. The account executive had wanted likely attendees for an upcoming webinar, Claude Code for Data Engineering.